`user.define_outcome` is the event that a client sends to define an outcome in a Claude Managed Agents (beta) session. An outcome sets up a rubric-graded iterate loop: a grader evaluates the agent's work against a rubric, and the agent iterates on it. The grader's evaluation is reported through events whose names match `span.outcome_evaluation_*`, so a client that follows the session's events can watch for that prefix.